A live URL that can be opened and shared in seconds is the result that one Claude marketplace listing promises for a dashboard request. To get there, by the listing's account, Claude writes the code and deploys it to Plotly Cloud, and the user's part is to describe the desired dashboard or data app. This description-to-URL workflow for Plotly Dash apps belongs to the Plotly Cloud plugin.